The phone at Martin's bicycle repair shop rings while his hands are covered in grease. Most callers want to book a service slot or ask about a bill, and he wonders whether something could answer for him if he simply explained the job in words.

ElevenAgents, from ElevenLabs, is presented for this kind of work. According to the ElevenLabs listing in the Claude marketplace, ElevenAgents lets users create natural-sounding AI voice and chat agents by describing what they want. The listing names five uses: customer support, phone answering, appointment scheduling, billing questions and lead qualification. Martin's calls fall under three of them: phone answering, scheduling and billing.

To build such an agent from a Claude chat, he would add the ElevenLabs plugin to Claude, sign in with ElevenLabs so that his workspace is connected, and describe the agent he wants.